**Finding the test result in the diagnostic report**

After a trial run on his laptop, Oumar, a systems administrator at a publishing house, scrolls through the chat looking for a sign that the provider reviewed Claude's action. He isn't sure what he is looking for.

The result of an Auto mode check test in Claude Desktop is read from the diagnostic report. Right after the test turn, Oumar goes to **Help > Troubleshooting > Generate Diagnostic Report** and selects **Export to file**. In the saved `.zip` file he opens `cli-diagnostics-log.txt` and searches for lines whose `event` is `cli_api_auto_mode_server_check`. Because every session on the device writes to this log, older lines from unrelated work may be mixed in. He counts only lines whose `timestamp` is later than the UTC time he noted before starting the test.